**Q: LaTeX to PDF plugin for Claude: what's in it, and what does it connect to?**

The plugin's Claude marketplace listing shows two components under "What's included". The first is Pagespool for LaTeX, which connects to `api.pagespool.com`. The second is `latex-to-pdf`, which the listing describes as being for use before writing or compiling LaTeX, the markup from which the PDF is produced. Of the two, Pagespool for LaTeX is the one listed with a connection address. Both belong to a plugin whose stated purpose is getting a resume, CV, cover letter, paper or set of slides as a PDF.